To save her usage limit, a researcher named Lucía runs a long, difficult market analysis on a less capable Claude model. She corrects it, retries, corrects it again, and many turns later still has no draft she would use.

She has been comparing cost per token, where tokens are the small units of text that Claude usage is counted in. The figure that matters more when choosing a Claude model is cost per task. A more capable model generally costs more per token, but it often finishes a difficult task in fewer turns. On long or hard work it can therefore cost less per task. This is one reason Anthropic recommends starting on Opus, which paid plans include. For an analysis like hers, Lucía selects Opus in the model menu next to the send button and compares how many turns it takes to finish.